**Decision guide: which lever to try on a costly Claude agent**

Anthropic's measurements show what each lever returned on specific workloads. Treat them as a guide to ordering experiments, since each figure belongs to one model and one benchmark.

**If the conversation is resent uncached, add prompt caching.** On tau2-bench retail, a conversational agent benchmark, Claude Sonnet 5 at default effort cost $0.223 USD a task uncached. With a cache breakpoint on the system prompt and another on the latest message, as the `cost-optimize` command configured it, the cost was $0.062 USD, 72% less.

**If caching is on, test lower effort.** Claude Opus 5 at `low` cost $0.119 USD against $0.142 USD at default, a 17% cut. It passed 77.8% on a three-run confirm against 76.0% at the start. Output tokens shrank by 34% and calls held flat.

**If a small score drop is acceptable, test a cheaper model.** The first search by the Claude API skill's `hillclimb` command finished on Claude Sonnet 5 at `low` with one cost-neutral prompt edit: $0.055 USD and 74.3%, 61% below the Claude Opus 5 start and within a preset 2-point band. For 10,000 monthly conversations, agent tokens went from about $1,350 USD to $470 USD.

**Expect less from prompt wording.** In that search, effort and model delivered the savings and prompt edits gave no durable gain. Turn count and the re-read cached prefix set the cost.

**If speed matters, weigh an elapsed-time clock against score.** On Anthropic's internal set of 70 research-level physics problems, a single Claude Opus 5.5 agent given a "time matters" sentence and a clock took 7% less time and cost 4% less on the typical problem. It scored 3.0 points lower (95% interval 0.4 to 5.6 lower).